Before promoting a grant-application assistant from staging to production, a nonprofit's engineer drafts a checklist of what carries over. In staging, the team uploaded funder guidelines, queued bulk scoring jobs and created reusable packages for formatting proposals. She assumes that swapping in the production key keeps all of it available.

It doesn't when staging and production are separate workspaces, the divisions that Claude Platform uses to separate environments inside one organization. Resources scoped to a workspace include:

- files created through the Files API
- Message Batches created through the Batch API
- Skills created through the Skills API

A request can reach these only when it runs in the same workspace that holds them. Her checklist therefore needs steps that upload the guidelines and create the Skills with requests running in the production workspace. The staging batches remain accessible to requests that run in the staging workspace.